**Running the same setup many times in Claude Managed Agents**

A developer who wants to repeat one kind of job, such as fixing failing tests in different files, does not redefine everything for each run. In Claude Managed Agents, the choice of model, system prompt and tools is stored once as an agent, and the container's packages and networking are stored once as an environment. What changes from run to run is the session, the resource that joins those two reusable pieces, mounts the files for that job and emits the stream of events showing the work. One session corresponds to one self-contained run.